Research is a Claude feature enabled from the (+) menu in the chat bar. It pulls from all relevant connected tools and from the web, and it delivers a comprehensive report with citations. Most Research reports finish in 5 to 15 minutes, while a complex investigation can take up to 45 minutes. Claude works in the background as it searches.